`jobChangeDate` is a Common Room contact property that holds the month a contact's new role started. It does not record when the move was detected, and detection often comes weeks or months later. For that reason, the watchlist skill in the Common Room plugin for Claude runs its job-change query on `memberJobChangedAt` over the last 90 days, even though its default window for other account changes is the last 7 days.